Internal MCP servers almost certainly block the Claude Office add-in until CORS is added to them, whereas public ones like Linear and Atlassian already permit it, according to Anthropic's claude-for-msft-365-install plugin. The fix for an `mcp_servers[].url` is made on that server. OTEL collectors have a similar gap, since most of them start out same-origin only. To let the add-in reach the collector named in `otlp_endpoint`, the admin goes to its OTLP/HTTP receiver and sets `cors.allowed_origins`.